Within the Claude marketplace plugin "Tumblr Posts Skills - Automations.app", tumblr-community-conversation is a drafting skill for community interaction on Tumblr. The plugin's listing says it drafts useful community prompts, discussion starters and responses to authorized Tumblr asks, and that it does so with respectful boundaries. It is one of 14 Agent Skills in the plugin.